Two per-tool settings went out in the same update to a language-learning app's lesson-editing agent, and they came back different. The developer had switched the toolset to `{"type": "always_ask"}`, which makes calls wait for approval. A brand-new entry now showed `always_ask`, while an older one still showed `auto`.

Claude Managed Agents on Amazon Bedrock (beta) works out each `configs` (C#, Go: `Configs`) entry's permission policy from what the request contains. An entry sent with no policy is saved with the toolset's policy from that same request, which explains the new entry. An entry that was read from the agent and sent back keeps its policy, even when the toolset's changes, which explains the older one.

Since an entry's policy overrides the toolset's, the older tool's calls can still run unapproved. The developer should set `{"type": "always_ask"}` on that entry and resend everything in `tools` that should stay.